**Q: What did Claude get back, and what did it say, when it asked Wolfram Alpha how far away Mars is?**

In the Claude Cookbook recipe "Using the Wolfram Alpha LLM API as a tool with Claude" (April 3, 2024; Anthropic Python SDK, model set to `claude-haiku-5-5`), the `wolfram_alpha` tool answered "What is the distance between Earth and Mars?" with a section labeled "Current result". In that run the value was 2.078 au (astronomical units). The tool result also gave unit conversions, including 3.109×10^8 km and 193.2 million miles, and a light travel time in vacuum of 17 minutes.

Claude presented the figure as the current distance, in au, kilometers and miles, and mentioned the light travel time. The 2.078 au figure belongs to that run, and the tool listed the average distance from Earth separately as 1.7 au.